**I assumed label blocking means Claude can never see a labeled item in Microsoft 365. Is that right?**

Not quite. When sensitivity label blocking is on (it's offered on Enterprise plans, with some exceptions), Claude's Microsoft 365 connector refuses Word, Excel, PowerPoint, PDF, and MP4 files in SharePoint and OneDrive, along with Outlook email, if they carry one of the Microsoft Purview sensitivity labels your Owner or Primary Owner chose. It also refuses items it checks when it can't determine their label. The gap is on Microsoft's side of the exchange: a labeled file for which Microsoft reports no label remains readable to Claude. The help center article "Block files and email from Claude by sensitivity label" describes what else isn't covered.